Issues that an analyst once escalated still need a decision when Claude drafts the requirements and design spec. The product owner takes each one to the owner of the policy involved and settles it ahead of any handoff to engineering, giving these items priority over the rest of the document. In Claude Academy's AI-native SDLC playbook, such items appear in spec.md as flagged areas of concern.